Ben must upgrade three services this week and can't decide how to split the work in Claude Code. Three questions settle it.

**Who coordinates?** With subagents, Claude delegates and collects results inside one conversation. With agent view (research preview), Ben hands off independent tasks and checks back. With agent teams (experimental, disabled by default), Claude plans, assigns, and supervises a group. With dynamic workflows, a script holds the plan.

**Must workers talk?** Teammates message each other directly. Subagents report to the conversation that spawned them, and agent view sessions report only to Ben, though cross-session messaging can pass findings between sessions he runs.

**Same files?** Worktrees (separate git checkouts) isolate subagents and his own sessions. Agent teams don't use them for teammates, so files must be partitioned.

His upgrades are independent and he wants to check back later, so agent view fits.